Three meeting views, 'speaker', 'gallery' and 'ribbon', can be chosen programmatically when a Zoom meeting is embedded with the Zoom Meeting SDK. An application does this by passing one of those strings to a method on its SDK client. The Zoom plugin's Embed Meetings guide names that method as `client.changeView()`, and switching to the speaker view would be written like this:

```javascript
client.changeView('speaker');
```